**Troubleshooting Claude Managed Agents in C#**

These entries cover the beta Managed Agents methods under `client.Beta` in the Anthropic C# SDK.

**A Managed Agents type doesn't resolve.** Check the `using` directives. Every type sits in the namespace of the resource it serves: `Anthropic.Models.Beta.Sessions` for `client.Beta.Sessions`, `Anthropic.Models.Beta.Vaults` for `client.Beta.Vaults`, and the same pattern for `Agents` and `Environments`. Confirm an uncertain name in the SDK repository.

**A tool call is paused.** See whether the agent's toolset uses `BetaManagedAgentsAutoPolicy`. The `auto` permission policy lets a call stop and wait for your approval. The code that streams the session's events is responsible for answering it.

**A custom tool ran and nobody was asked.** That is the default for `BetaManagedAgentsCustomToolParams`. Such a tool needs its own `PermissionPolicy` before any approval applies to it.

**The trace link has the wrong workspace.** A session's trace is at `https://platform.claude.com/workspaces/default/agents/sessions/{session.ID}`. That form fits API keys in the Default workspace. For other keys, swap `default` for the ID of your workspace.

**A session was started without a budget.** There is no way to attach one afterward. Pass `Budget` to `client.Beta.Sessions.Create` when creating the next session.

**An uploaded file isn't mounted in the session.** Look at the create call for a `Resources` entry. With `meta` holding the Files API upload's metadata, the line to add to `client.Beta.Sessions.Create` is:

```csharp
Resources = [new BetaManagedAgentsFileResourceParams { FileID = meta.ID }],
```